**Reasoning support across clouds**

An organization might call Claude through Claude Models on Google Cloud, whether Google managed or Anthropic managed, while another team uses Microsoft Foundry and a third relies on Amazon Bedrock, including bedrock-runtime. All of them can have a supported model reason before it answers, as can users of Claude Platform on AWS and the Claude API. The feature in question is thinking, and its status is stable in each of these places.